The Zoom Cobrowse SDK comes with four credentials: SDK Key, SDK Secret, API Key and API Secret. They are copied from Zoom Marketplace (marketplace.zoom.us) by opening the Video SDK App and going to its Cobrowse tab. According to the zoom-cobrowse-sdk skill in the partner-built Zoom plugin, the API Key and API Secret are optional and are used for REST API calls. Both are private and belong on the server side only.